**What an AI agent is: a textbook passage**

Anthropic's guide "Building Effective AI Agents" begins its executive summary with two short sentences: "Generative AI answers questions. AI agents solve problems." The guide argues from this contrast that agents can scale operations in ways current automation could not. It names three kinds of work: open-ended problem-solving, dynamic decision-making, and complex multistep processes where the path forward isn't predetermined.

The guide defines the term at two levels. In business language, an AI agent is a smart digital assistant that works independently to solve complex business problems, using tools that connect to a company's real systems. In technical language, it is an evolution of large language models that can autonomously direct their own processes and tool usage to accomplish complex tasks.

Traditional automation is the point of comparison. It requires rigid prewritten scripts, and every step has to be mapped in advance. An agent, as the guide describes it, proceeds differently: it assesses a task, chooses appropriate tools, tries approaches, evaluates the results and adjusts its strategy as needed. The guide likens this to the way a skilled employee tackles an unfamiliar project.

Four abilities explain why such systems are powerful, according to the guide. The first two are autonomous reasoning and tool selection. These are combined with the ability to recover from errors and with persistence toward completing the goal.